**When Claude Code refuses `bypassPermissions` and ignores ordinary settings files**

One Claude Code mode refuses `bypassPermissions`, refuses new cloud sessions, and reads settings from just two places: managed settings and the `--settings` flag. In the same mode, the built-in file tools can reach only the working directories plus some of Claude Code's own files. This is restricted mode, built for evaluation harnesses and enabled with `--restricted` on v2.1.248 or later. Settings for such a run can be supplied explicitly:

```bash
claude --restricted --settings ./settings.json -p "query"
```